**Parent of the `anthropic.environment.work` span**

`anthropic.environment.work`, the OpenTelemetry span for a work item in a self-hosted sandbox, takes as its parent whatever span is current in the application at the moment the work item arrives. The item arrives through the environment worker or the work poller, the Anthropic SDK helpers that claim work items. With no current span, it has no parent. The CLI command below always produces it as a root span:

```bash
ant beta:worker poll
```